**`model_context_window_exceeded` in the Anthropic Java SDK**

`model_context_window_exceeded` is a stop reason, a value that reports why a response ended, and its name refers to the model's context window being exceeded. The Anthropic Java SDK added it in version 2.51.0, released on 2026-07-23. It was the single feature in that release.